**Someone on my team wants to tweak an API-created Claude Tag credential in claude.ai. Harmless, right?**

It may not be. A change in claude.ai can turn a credential that you added through the Claude Tag API into a read-only one, and from then on the API can't rotate its secret. A credential is read-only when, for example, it has a setting that the API lacks, such as a limit on HTTP methods, or when it isn't enabled in claude.ai.

After the edit, fetch the credential with `GET /credentials/{credential_id}` and look at `read_only`. If it's `true`, API updates and deletes return `400` with `credential_read_only`, and further changes belong in claude.ai. The Claude Tag API is in beta for Claude Enterprise organizations only.